**Design note: choosing a control for model availability across Claude products**

*Context.* A Claude Enterprise organization wants one list of allowed models, and its members use Claude Code in several places as well as other Claude products. Two mechanisms are candidates.

*Option 1: Claude Code managed settings.* The `availableModels` setting in `managed-settings.json` restricts models for local Claude Code sessions in the terminal or IDE. Its reach ends there, since cloud sessions and Claude Code in Claude Desktop are not covered.

*Option 2: model access settings.* Configured in Organization settings > Models, these are enforced in Chat (web, desktop, mobile), Claude Cowork, Claude Code (terminal, cloud sessions, desktop), Claude for Microsoft 365, Claude Tag, and Claude Design. Claude in Chrome and Claude Security are not yet supported.

*Using both.* The two mechanisms work together in the Claude Code CLI and IDE. A member sees a model only if it is listed in `availableModels` and also enabled by their model access settings. Either one can remove a model. Because `availableModels` has no effect on cloud sessions or Claude Desktop, a member could then see different models in different places.

*Decision.* Use model access settings alone, which is Anthropic's recommendation for consistent behavior across all Claude Code surfaces.

*Consequences.*
- Members should run Claude Code CLI version 2.1.199 or later. An older CLI keeps showing disabled models and effort levels in its picker and then has requests using them rejected.
- Claude in Chrome and Claude Security remain outside the policy until model access settings support them.